**Q: I set `title` and `description` on a `Workflow` call in the TypeScript Agent SDK and they have no effect. Where do they belong, and how should an inline script start?**

The `Workflow` tool (Agent SDK v0.3.149 and later) ignores those two input fields, because the script's `meta` block sets the title and description. An inline script goes in the `script` field and must begin with `export const meta = { name, description }` written as a literal:

```typescript
export const meta = { name: "repo-audit", description: "Audit the repository" }
```

The body follows and uses `agent()`, `parallel()`, `pipeline()` and `phase()`. You can also add an optional `phases` array to `meta`, which groups agents under named stages in the progress view.